An agent that should have a CSV available from the start of its session gets the file mounted by the call that creates the session. In Claude Managed Agents with the Ruby SDK, the mount is a hash with three keys: the type `"file"`, the ID of the uploaded file, and the path to mount it at. That hash goes into the `resources:` list of `client.beta.sessions.create`, beside the existing agent and environment IDs:

```ruby
session = client.beta.sessions.create(
  agent: agent.id,
  environment_id: environment.id,
  async_tools: {type: "enabled"},
  resources: [{type: "file", file_id: file.id, mount_path: "/data.csv"}]
)
```